The dispatcher in a bookshop's inventory chatbot threw an "unknown tool" exception on a conversation about opening hours. No slow supplier search had been started, yet the response contained this block:

```json
{ "type": "tool_use", "id": "toolu_02", "name": "wait", "input": { "timeout_seconds": 120 } }
```

The developer had declared the wait tool, `wait_20261101`, for async tools on the Messages API and handled it only while a search was in progress. Once the tool is in `tools`, Claude Opus 4.8 and newer models can call `wait` in any response, even when no call is running. The API doesn't answer such a call and doesn't act on `timeout_seconds`. The application has to answer it with a `tool_result` block.

The dispatcher needs a `wait` branch that is always active, inside a hand-written tool loop. The SDK's tool runner doesn't support async tools and replies `Error: Tool 'wait' not found`.